"A reader who verifies everything verifies nothing" is the reasoning behind keeping citation tags distinct, so that the real verification work stays visible. Under this approach, something found on the web stays `[web search — verify]`, something taken from a user's substantiation files stays `[user provided]`, and something retrieved by a tool stays labeled `[Westlaw]`, `[CourtListener]`, `[FTC site]`, `[NAD]`, `[platform policy]` or with the MCP tool's name. Removing or merging these labels is forbidden by `marketing-claims-review`, a skill in the product-legal plugin of Anthropic's claude-for-legal repository.